Each morning a board game rules assistant runs a warm-up: it asks the Claude API to measure a request containing the full rulebook, hoping this free call will preload the text so the first player's question is cheaper and faster.

The warm-up does not preload anything. The call goes to the token counting endpoint, which provides an estimate without using caching logic. Prompt caching, the feature that reduces cost and latency on repeated prompts by caching prompt prefixes, occurs only during actual message creation.

A token counting request may still include `cache_control` blocks, so the developer can count the same marked-up rulebook prompt without removing them. They trigger no caching there. The developer should drop the warm-up, keep the endpoint for reading `input_tokens`, and rely on real Messages API requests for caching.